A training company's developer exports slide decks that instructors attached to claude.ai chats, hoping to reuse them in a course library. A download saved under its PowerPoint name turns out to hold plain text, and she suspects her code.

Her code may be correct. The Compliance API's file content endpoint, available to Claude Enterprise organizations, streams the content that claude.ai stored, which is not always identical to the upload. Some documents attached to chats, for example Word files, PowerPoint files, and some PDFs, are stored as the text that claude.ai extracted from them. For these, the endpoint returns the extracted text under the original file name, and the original document is not available through the Compliance API.

Images can differ too, since they can be served as a processed copy. Her library should inspect the returned bytes to learn each file's format and accept that some decks arrive as text.